You still have Anthropic's approval to wait for after the Claude Console hands you a user profile. Take an application on Claude Platform with no approved profile: the Console asks about end users, Enterprise Frontier Safeguards (EFS) is selected, and the reply is **No**. The Console then creates a profile, or selects one, to cover the whole application. That profile is marked as non-promptable, and test requests and real traffic come after Anthropic approves it.